A materials-science lab has built its experiment-planning assistant around Claude Mythos models and now wants cloud hosting. Planning threads last all semester; the researchers need old reasoning compressed into a summary and the latest protocol discussion passed along exactly.

Keep-tail compaction (beta header `compact-2026-09-04`) provides this, with Mythos coverage that varies by host. Claude Models on Google Cloud (Google managed) and Microsoft Foundry (hosted on Anthropic) list three versions: Claude Mythos 5.2, 5.1 and 5. Amazon Bedrock lists Claude Mythos 5.1 and 5. Amazon Bedrock (bedrock-runtime), used through the InvokeModel API with the beta in the request body, lists Claude Mythos 5.2 and 5.1. Claude Platform on AWS and Microsoft Foundry (hosted on Azure) list no Mythos model for the feature. Claude Mythos 5.1 is the version common to all four cloud listings that carry Mythos.